Suppose a QA analyst has just tested two designs of a customer support agent, and the streamlined one failed a task that the older design passed. He is unsure whether to report the new design as worse.

He is following the runbook for the Tamberwick Home support-desk example in Anthropic's single-agent-loop-kit GitHub repository. It compares `baseline`, a router in front of six subagents, with `single`, the same agent as one loop, on the same eval. The runbook's position is direct: "Whatever the comparison prints is the result." So the loss stands as printed.

The runbook also says what to do before interpreting it. If the single loop loses a task, he should read that task's trace, the record of the run, in `.claude/hillclimb/support-desk/single/traces/` before he draws a conclusion. His next step is to open that folder and find the trace for the lost task.